Reviewing a session, an engineer at a ticketing platform sees the agent follow release steps that nobody on her team gave it. A contractor had committed them to the repository under `.claude/skills`.

That is expected on self-hosted Claude Managed Agents. An agent can follow skills found in the `.claude/skills` directory of its session's repositories, which means that anyone able to commit there can instruct the agent. The setting `git.repository_skills` (`CMA_GIT__REPOSITORY_SKILLS`) decides whether the server tells a session's agent to look for skills in that directory, and it defaults to `true`.

She can set it to `false` in the settings file and restart the servers, but this only stops the server's pointer. An agent that lists the repository's files can still come across a skill and follow it. Commit access to `.claude/skills` therefore remains a way to instruct the agent under either value.